**Q: Which inbound ports do I open so Anthropic can send tool calls to my self-hosted Managed Agents sandbox?**

None. Outbound HTTPS is all the environment worker requires. The worker is the process you run on your own infrastructure, and it polls the self-hosted environment's work queue for sessions, runs the requested tool calls locally, and posts results back.

For the prebuilt `ant` CLI worker (`ant beta:worker poll`), check two host requirements as well. The operating system must be Linux or macOS, and Bash must exist at exactly `/bin/bash`. Having Bash only at some other path doesn't meet the requirement. Self-hosted sandboxes for Claude Managed Agents are in beta under the header `managed-agents-2026-04-01`.